The top-level `system` argument takes two shapes in the Anthropic Python SDK's `client.messages.create`, where it supplies the system prompt for a Claude API request. The simpler shape is a plain string:

```python
response = client.messages.create(
    model="claude-opus-5-6",
    max_tokens=16000,
    system="You are a helpful coding assistant. Always provide examples in Python.",
    messages=[{"role": "user", "content": "How do I read a JSON file?"}]
)
```

The other shape is a list of blocks written as `{"type": "text", "text": ...}`. A block in that list can also carry a `cache_control` field, the marker used for prompt caching.